A council of Claude Code instances working together is one of two topics named in the description of a session at Code with Claude. The other topic is how the capabilities of Claude Code can be extended for producing documentation and marketing assets. On claude.com, the session that covers both appears under the title "Giving Claude Code Eyes: Building a Local Video Intelligence Pipeline."